After writing a personal AI use policy, a learner is prompted to find the one decision in it that depended on the analysis: the decision that would have come out differently, or would not be there at all, had the analysis been skipped. This prompt comes from the reflection in the "Putting It All Together" lesson of AI Fluency for Creative Work on Claude Academy.